**Q: I'm pulling together last year's expenses and I'd love to do it from my inbox. Does Anthropic send Claude invoices by email, or do I have to turn something on first?**

They are sent automatically. Every invoice for a Claude Pro, Max, or Ultra plan purchased on the web is emailed to your billing email address. To collect past ones, search that inbox for the subject line "Your receipt from Anthropic." The same invoices are also available inside Claude, in the Invoices section of Settings > Billing, where a "View" button opens each one. If you subscribed through Claude for iOS or Claude for Android, your receipts are managed through your Apple App Store or Google Play account.